Code running in Node.js, Deno, Bun, or a browser can call the Claude API with Anthropic's TypeScript SDK, published to npm as `@anthropic-ai/sdk` and currently at `1.25.0`. Python developers who want either synchronous or asynchronous clients, together with Pydantic models, use Anthropic's Python SDK. That package is found on PyPI under the name `anthropic`, with `2.25.0` as the newest release.